**Telling AWS callers apart**

Sofia's company uses Claude through Amazon Bedrock, and she maintains a PHP tool that groups activity by the kind of caller behind it. Her code has a fixed list of kinds. It has no entry for a named AWS user or for the account's root login, so both would land in her "other" bucket.

Version 1.22.0 of the Anthropic PHP SDK (2026-12-16) added caller types for exactly these two cases: IAM user and root user, both for Amazon Bedrock. A caller type identifies what sort of identity made a call. Sofia updates the SDK to 1.22.0 or later, where these types are present, and extends her list with one branch for IAM users and another for the root user.